**The `compact-2026-09-04` beta and the Go tool runner**

`compact-2026-09-04` is a beta that lets the developer decide when a conversation is compacted. A request carrying the `Compaction` param returns a single `compaction` block, and that block then replaces the messages it summarizes. The Anthropic Go SDK's tool runner performs these steps when `runner.CompactBeforeNextTurn()` is called. The runner doesn't add the beta on its own, so it has to be listed in `Betas`.

```go
runner := client.Beta.Messages.NewToolRunner(tools, anthropic.BetaToolRunnerParams{
	BetaMessageNewParams: anthropic.BetaMessageNewParams{
		Model:     anthropic.ModelClaudeSonnet5_6,
		MaxTokens: 1024,
		Betas:     []anthropic.AnthropicBeta{anthropic.AnthropicBetaCompact2026_09_04},
		// Messages: ...
	},
})
```